**I'm mocking the Claude API's invite lookup for tests. What do sample values for the address, role, status and groups look like?**

The example response of Get Invite (`GET /v1/organizations/invites/{invite_id}`), the endpoint that retrieves an organization invite by ID, gives you one value for each. Its `email` is `"user@example.com"`, its `role` is `"admin"`, its `status` is `"pending"`, and `rbac_group_ids` is an array of strings. As an excerpt:

```json
{
  "email": "user@example.com",
  "rbac_group_ids": [
    "string"
  ],
  "role": "admin",
  "status": "pending"
}
```

These four fields sit at the top level of the returned `OrganizationInvite` object. In your mock, keep `rbac_group_ids` as an array even with one element, as the example does.